**Q: Once the corporate-legal board-minutes skill knows which meeting I mean, what details will it want me to confirm?**

Four pieces of meeting metadata get confirmed or filled in by the board-minutes skill in Anthropic's claude-for-legal repository. One is the meeting type, either the full Board of Directors or a named committee. Next come the date and time, and then the location or platform, which may be an in-person address, Zoom, Teams or telephonic. The last item concerns who called the meeting and notice: whether proper notice was given or whether it was waived. On that point the skill notes that a waiver of notice is a common exhibit to the minutes.